**Step verification in computer use**

Step verification is a prompting habit for the Claude API computer use tool, which gives Claude mouse, keyboard and screenshot access to a desktop. It exists because Claude (with supported models such as Claude Opus 5.5) sometimes proceeds as though an action worked without explicitly checking the result. You can add this instruction to the prompt:

```
After each step, take a screenshot and carefully evaluate if you have achieved the right outcome. State in one sentence what the screenshot shows and whether the step succeeded. If it didn't, try again. Only when you confirm a step was executed correctly should you move on to the next one.
```